**A Zoom refresh token works for one refresh**

An app that sends Zoom the refresh token `xyz789` gets back a different one, such as `uvw012`, and from that moment `xyz789` is invalid. Sending the old value again is ruled out; only the newest token can be used for the next refresh. How long the new token lasts is not fixed, though roughly 90 days is common. This swap happens on every refresh and is called refresh token rotation. The example values come from the partner-built Zoom plugin's token-lifecycle guide in anthropics/knowledge-work-plugins.